`getMeetingWithRetry(meetingId, maxRetries = 3)` is a sample JavaScript function in the partner-built Zoom plugin for Claude. It wraps `getMeetingDetails`, which fetches a meeting from the Zoom REST API, in a loop of up to three attempts by default. It retries on HTTP 429, retries on HTTP 401 if attempts remain, and rethrows any other error.

```javascript
async function getMeetingWithRetry(meetingId, maxRetries = 3) {
  for (let attempt = 1; attempt <= maxRetries; attempt++) {
    try {
      return await getMeetingDetails(meetingId);
    } catch (error) {
      if (error.response?.status === 429) {
        // Rate limited - wait and retry
        const retryAfter = error.response.headers['retry-after'] || 1;
        await new Promise(r => setTimeout(r, retryAfter * 1000));
        continue;
      }
      if (error.response?.status === 401 && attempt < maxRetries) {
        // Token expired - refresh and retry
        await refreshAccessToken();
        continue;
      }
      throw error;
    }
  }
}
```